A head of security has a call with an AI vendor tomorrow and so far holds only the vendor's written policies. She wants questions that go deeper. Meir Amiel, Salesforce's President and Chief Trust and Infrastructure Officer, offered advice for security leaders weighing frontier AI in an interview Anthropic published on December 18, 2026: "Don't stop at the policy level. Dig into the architecture and ask the hard questions."

He named four to ask. Who holds the keys? Where does the data actually live? Can an operator get into a running system without the customer knowing? What happens if the software itself fails or is compromised? Each question concerns how the system is built rather than what a policy states, which matches Amiel's broader position that security, privacy, and controls need to be built into the architecture from the beginning. She can put all four on the agenda.